**Q: What matcher do I put on `TaskCreated` so it only fires for some tasks? Same question for `TaskCompleted`.**

There is no matcher to set. A matcher is the filter that many Claude Code hook events use to decide whether a handler runs; `SubagentStart`, for example, filters by agent type name. `TaskCreated` and `TaskCompleted` don't support matchers, and each one fires on every occurrence of its event.

To act on only some tasks, put the condition inside the handler. A command hook gets the event's JSON on stdin, so your script can read a field such as `task_subject` (the task's title), check it, and run `exit 0` for tasks you don't care about.